Learners who want their understanding checked as they go, and a badge tied to finishing, get both in one Claude Academy course on Claude with Google Cloud's Vertex AI. Each of the eight topic modules ends in its own quiz, and a final assessment quiz brings the count to nine. The course with this quiz structure and a completion badge is "Claude on Google Cloud".